**Claude Tag replied with a link instead of adding my repository**

*Q: First time trying this. I sent Claude a direct message asking it to add a repo from our GitHub Enterprise Server, and it answered with a link to connect something. I connected it, but the repo hasn't shown up. Should I wait?*

Ask again instead of waiting. In a one-to-one direct message, Claude Tag reaches repositories on a registered GitHub Enterprise Server host through your own GitHub Enterprise account. When a sender hasn't connected that account on claude.ai yet, Claude replies with a link to connect it. After connecting, you ask Claude to add the repository again. It is added only if your account has push access to it and your organization's GitHub App installation includes it.